When an enterprise requirement concerns a Model Context Protocol (MCP) extension and is not about authorization, its destination is the Extensions Working Group (Extensions WG). Requirements of this kind are bundled together and supplied as input by the MCP Enterprise Interest Group, whose mandate is to surface protocol-level gaps and channel them to the Working Groups that do specification work.